Two routes exist for giving a request a second attempt on a different model after Claude Fable 5.2's safety classifiers decline it. One is retry logic written in the application. The other is a request parameter, in beta on the Claude API and on Claude Models on Google Cloud (Anthropic managed), that works only with the `server-side-fallback-2026-07-01` beta header:

```text
fallbacks: "default"
```